**Q: Beyond the one headline probability, what numbers does Clinical Trial Forecast have to report in its summary statistics?**

The skill's `sim_finalize.md` prompt (anthropics/life-sciences) sets a minimum list for `summary_stats.json`. It includes overall PTS (the simulation's probability of success) with its 95% Monte Carlo interval, efficacy-only PTS, the probability of operational failure, and conditional power at point estimates. For each primary or co-primary endpoint it requires the true placebo-adjusted effect as a median and 95% interval. Also required are P(true effect > 0), P(true effect < half the phase 2 estimate), P(true effect below the effect the sample size was powered for) if known, the observed effect conditional on success, the reference-class base rate, and any second-trial or head-to-head probability the model reports. The winner's-curse gap and most likely observed outcome band appear too.